**Why does prompt caching make my Claude API calls start faster?**

*I turned on prompt caching to save money, but responses also seem to begin sooner. Is that real?*

It's real. Prompt caching stores the processed form of a prompt's prefix, meaning its opening part that repeats from call to call. When a Claude API request reads that cache, the prefix isn't reprocessed, so time to first token (TTFT), the wait before output begins, goes down. The drop applies to every call that reads the cache, not to calls that miss it. How many seconds you gain depends on the model, your workload, traffic load, time of day and the network, so time it yourself instead of assuming a figure.